**`MessageParam` assignment shares the underlying message in Go v2 (Claude API)**

`MessageParam` in the Go SDK v2 (API version `2026-10-21`) is a union whose fields, such as `OfUser`, are pointers. A copy therefore refers to the very message that the original refers to:

```go
duplicate := message
duplicate.OfUser.Content = blocks // message changes too
```

This differs from v1, where the type was a single struct with `Role` and `Content` fields. There, assigning to `duplicate.Content` altered the copy and left the original as it was.